**Turning an approval click into an ERP update**

After a user presses Approve or Reject in Zoom Team Chat, the bot has to learn which decision was made and which expense it applies to. Because the buttons carry the values `approve_${expenseId}` and `reject_${expenseId}`, one line recovers both from `action`, which holds `payload.actionItem.value`:

```javascript
const [decision, expenseId] = action.split('_');
```

The bot next awaits `updateERPStatus(expenseId, decision)`, followed by `sendConfirmation(payload.toJid, decision)`. Zoom's zoom-erp-chatbot-sample places this logic in its case for the `interactive_message_actions` event, according to the Zoom plugin's Team Chat samples reference.